**Q: Could you walk me through what happens once an event reaches an always-on agent? I'm also unsure when it picks up an old conversation and when it starts fresh.**

Anthropic's guide "Building always-on agents" lays out the flow. The handler, usually an HTTP endpoint, writes the new event to the event inbox and wakes the worker. The worker reads whatever is pending and starts a run. It passes the events to the agent loop, waits for the run to finish, and marks those events as done. A session is the transcript of messages and tool calls. Events that continue earlier work, such as a user's reply, resume an existing session, and everything else starts a new one.